`ExtraHeaders` and `WithOptions` together cover custom HTTP request headers in the Anthropic C# SDK for the Claude API. Passed inside `ClientOptions` at construction, `ExtraHeaders` goes out on every request from that client. `WithOptions` applies headers to a copy of an existing client. Writing `new AnthropicClient { ExtraHeaders = ... }` is neither of these, and it fails to compile.

```csharp
AnthropicClient client = new(new ClientOptions
{
    ExtraHeaders = new Dictionary<string, string> { ["anthropic-workspace-id"] = "wrkspc_..." },
});

var copy = client.WithOptions(options => options with
{
    ExtraHeaders = new Dictionary<string, string> { ["anthropic-workspace-id"] = "wrkspc_other" },
});
```